**Discovering selectors from the rendered page before acting**

To act on a running dynamic web app, a Playwright script needs selectors that match the rendered state of the page. Claude gets them by navigating to the app and waiting for the `networkidle` load state, then capturing a screenshot or inspecting the DOM, then picking out selectors from what rendered. Only in the fourth step does it execute actions with them. The webapp-testing skill in Anthropic's anthropics/skills repository calls this sequence reconnaissance-then-action.